Settings > Account lists Claude Code sign-ins together with your other Claude sessions, provided you used your Claude account to authenticate into Claude Code. From that list you can see those sign-ins and log out of them. When the sign-ins don't appear there, their authorization tokens are managed in Settings > Claude Code instead.